**"Your own OAuth client": when it's required and what to set**

"Your own OAuth client" means a client that you register yourself with the authorization server for an MCP server that Claude Enterprise reaches through an MCP tunnel. It is required when the server offers no dynamic client registration and also doesn't support Claude's OAuth client, which uses a Client ID Metadata Document. During registration, give it this callback URL, then record the client ID:

```
https://claude.ai/api/mcp/auth_callback
```